**Per-message effort beyond the Claude API**

Per-message effort, the feature that changes Claude's effort level mid-conversation with a `system` message, has beta status on the Claude API and on six other platforms:

* Amazon Bedrock
* Amazon Bedrock (`bedrock-runtime`)
* Claude Platform on AWS
* Claude Models on Google Cloud (Anthropic managed)
* Claude Models on Google Cloud (Google managed)
* Microsoft Foundry

Support covers select models on each platform. Amazon Bedrock, for example, offers it for Claude Fable 5.1, Claude Mythos 5.1 and Claude Opus 5.5.